Windsor.ai for Paid Media, a plugin listed in the Claude marketplace, controls a range of Google Ads settings. It can set budgets, bidding strategies, target CPA (cost per acquisition), target ROAS (return on ad spend) and max CPC (maximum cost per click). It can also set locations, languages and ad schedules. The listing states that Claude asks the user to confirm each of these changes.